The `PairedDelta` object has five fields in hillclimb state schema v2, which defines `state.json`, the handoff from an adapter to the renderer that produces `report.html` in the claude-api skill's eval reports. A variant is one version under evaluation, and the reference is the version it is compared against.

```ts
{
  mean:  number,                  // mean of per-case (variant_mean - ref_mean)
  ci_lo: number, ci_hi: number,   // Wald CI over per-case deltas
  n:     number,                  // cases present in BOTH variants
  significant: boolean,           // CI excludes zero
}
```

`mean` averages the per-case differences, while `ci_lo` and `ci_hi` bound a Wald confidence interval over them. `n` counts only the cases that both variants have. `significant` is true when the interval excludes zero.